`report.html` from the claude-api skill's eval builder should be opened and sampled for render bugs before anyone relies on it. In the full viewer, that means three sets of clicks. Open at least two examples in the Transcripts tab. Open one passing case and one failing case in the Eval table. If there is more than one variant, open every non-baseline row in the Summary table.